A manager with 5-8 direct reports sits in the healthy range, while one with fewer than 3 or more than 12 shows a warning sign. By those figures, a manager of 2 people and a manager of 13 people would both fall on the warning side. This is the span of control benchmark given by the org-planning skill, which belongs to the human-resources plugin in Anthropic's knowledge-work-plugins GitHub repository.